**Q: Endpoint URL for the Messages API on Claude Platform on AWS?**

Send the request to this address, with your AWS region filled in:

```
https://aws-external-anthropic.$AWS_REGION.api.aws/v1/messages
```

The region is part of the hostname, between `aws-external-anthropic` and `api.aws`, so `$AWS_REGION` has to be set before curl runs. The path, `/v1/messages`, is the same one that the direct Claude API uses at `https://api.anthropic.com/v1/messages`. This URL comes from the Claude Platform on AWS example for the beta Create a Message endpoint, which signs the request with AWS SigV4 and names the model in the JSON body as `"model": "claude-opus-5-5"`.